Seeding with `client.beta.memory_stores.memories.create` is an optional step that pre-loads reference material into a Claude Managed Agents memory store (public beta, text documents that persist across sessions) before any session runs. In the Python SDK the store ID comes first, as a positional argument:

```python
client.beta.memory_stores.memories.create(
    store.id,
    path="/formatting_standards.md",
    content="All reports use GAAP formatting. Dates are ISO-8601...",
)
```

The call never overwrites. If `path` is taken, it returns `409` with `memory_path_conflict_error` and the `conflicting_memory_id`. Credentials, API keys and tokens must stay out of `content`, since memories are replayed verbatim into later sessions.